**How Claude Code finds a saved memory**

Claude Code's auto memory keeps each memory in a separate topic file, such as `user_role.md` or `feedback_testing.md`, stored by default in `~/.claude/projects/<project>/memory/`. Claude reads from and writes to these files as the session goes on, so it needs a record of which file holds what. An index in the same directory provides that record, with a single line for every memory. While auto memory is on, the index's first 200 lines or 25KB, whichever comes first, load when the session starts. The index is named `MEMORY.md`.